**Must I write a loop that forwards messages between the two models?**

*Before I build plumbing for Claude's advisor tool, how much of it is on me?*

No forwarding loop is needed. With the advisor tool (beta, header `advisor-tool-2026-03-01`), Anthropic handles the exchange. After the executor (the model doing the task) calls the tool, the advisor model runs server-side in a separate inference pass and receives the executor's transcript as quoted context. Its response goes back to the executor as an `advisor_tool_result` block, and the executor keeps generating with the advice in view. One `/v1/messages` request contains the whole sequence, with no extra round trips on your side. The exception to handle is a turn that pauses mid-call, which you resume by sending a follow-up request.